**Q: Which tools come with the Black Duck Security Scanner plugin? Exact names, please.**

There are two:

- `run_changes_security_scan`
- `run_security_scan`

Both appear under Tools in the Claude marketplace listing for Black Duck Security Scanner, the plugin that offers AI-powered security vulnerability scanning via Black Duck Signal in Claude Desktop. The listing describes the plugin as able to scan git changes, individual files or full projects for vulnerabilities, with results exposed as MCP resources for detailed AI-driven analysis. It also notes that scanned source content is transmitted to Black Duck's remote analysis endpoint for processing.